**`ZOOM_ACCOUNT_ID`**

`ZOOM_ACCOUNT_ID` is an optional `.env` key for Zoom Phone integrations. The environment variable reference in the Zoom Phone skill of the partner-built Zoom plugin for Claude marks it "Optional (S2S patterns)", where S2S stands for server-to-server, and says that it is used for account-level service integrations. The value is found in Zoom Marketplace among the Server-to-Server OAuth app credentials.

```
ZOOM_ACCOUNT_ID=
```